The operations coordinator of a software consultancy keeps a shared calendar for staff in California, the United Kingdom and Japan. Several engineers have asked her to block out the day of Anthropic's developer gathering nearest to them, and she needs the places and dates.

The gathering is Code with Claude, a series of one-day developer events hosted by Anthropic. Anthropic scheduled it in three cities, each on its own date. San Francisco came first, on May 6. London was set for May 19, and Tokyo for June 10. The coordinator would enter May 6 for the California engineers, May 19 for those in the United Kingdom, and June 10 for the colleagues in Japan. In-person seats at Code with Claude in these cities were given by application.